**How do I keep a commerce agent modular by domain without passing work between multiple agents? And has anyone compared the options?**

Anthropic's commerce agents guide, dated September 2, 2026, recommends agent skills. A skill's instructions load into the main agent, which already holds the entire history. According to the guide, this gives per-domain modularity and context control similar to subagents without the "handoff tax," meaning the lost state, extra tokens and added latency of passing work to a subagent.

Anthropic ran comparisons across several enterprise deployments. It reported that a single agent with skills consistently outperformed both the one-prompt-for-everything design and the subagent design on quality, often at a lower cost and latency per task.